An unserved custom tool is one that the agent can call but that no worker or client handles. In Claude Managed Agents (beta) on a self-hosted sandbox, calling such a tool produces no result. The session sits `idle`, and its stop reason reads `requires_action`. A call awaiting your tool confirmation shows the identical status and stop reason, so confirm which of the two applies before changing your worker or client.